# Decision guide: Claude Science can't reach a website or database

Some plugins of Claude Science (beta, inside Claude) look things up on public websites. When a lookup fails, two questions lead to the fix. If the code runs on a machine you connected, separate guidance on letting code reach more websites applies.

## Does a plugin cover the site?

- **Yes:** add the plugin that covers it. On Team and Enterprise plans, an Owner may have to add it first. For failed paper searches on OpenAlex, the site `api.openalex.org` may be waiting to be allowed.
- **No:** on Pro, Max, or Ultra, look for allowed websites or allowed domains in **Settings > Capabilities**. On Team or Enterprise, ask an Owner.

## Which plan are you on?

| | Pro, Max, Ultra | Team, Enterprise |
|---|---|---|
| Who checks | You | An Owner |
| Where | **Settings > Capabilities** | **Organization settings > Capabilities** |
| Internet toggle | **Use the internet while making files** (**Allow network egress** in some accounts) | **Allow network egress** |
| Plugin toggle | **Allow plugin-listed web requests** | **Allow plugin-listed web requests** |
| New plugin sites | Allow them if a notice about new resources appears | An Owner may need to allow a site that a plugin update added |

Both toggles should be on. For a Team or Enterprise organization, searching scientific databases and other websites may not be available.

## After the change

Ask Claude again. If that fails, wait a few minutes and start a new chat. Network settings from the closed Claude Science desktop app don't take effect in Claude by themselves.